A price comparison extension, written in TypeScript, used the SDK's one-step call that returns an already parsed object. After the developer let Claude search the web for current prices, that object began to fail or hold the wrong content.

The cause is which block gets read. For structured outputs, the parse helpers in the Python and TypeScript SDKs, such as TypeScript's `client.messages.parse()`, read the first `text` block of the response. When JSON outputs (`output_config.format`) run alongside server tools such as web search, an earlier block can hold JSON or text that Claude wrote around a tool call. The JSON to read sits in the last `text` block.

For these requests, the developer calls `client.messages.create()` in place of the parse helper, still sending `output_config.format`. The code then picks the last `text` block and parses its JSON. A Python version of the product would need the same change.